The file `./out/lp-pack-<fund>.xlsx` comes out of the Valuation Reviewer managed agent, a template in Anthropic's anthropics/financial-services repository that stages reporting for limited partners (LPs). Of the template's three isolation tiers, the one that writes it is the only one with `Write` and `Edit`, which it holds alongside `Read`. That tier has no connectors and stays away from untrusted GP documents. It is the Write-holder, named `publisher`.